**Comparing BlockchainQuery's tools across four protocols**

The BlockchainQuery plugin for Claude, which reads blockchain data through Pocket Network, names its protocol-specific tools with a prefix. Four prefixes appear in its marketplace listing, and the groups differ in size.

| Protocol | Count | Listed tools |
|---|---|---|
| EVM (Ethereum Virtual Machine) | 9 | `evm_call`, `evm_get_balance`, `evm_get_block`, `evm_get_transaction`, `evm_get_receipt`, `evm_get_logs`, `evm_estimate_gas`, `evm_get_token_info`, `evm_call_contract` |
| Cosmos | 6 | `cosmos_get_balance`, `cosmos_get_staking`, `cosmos_get_validators`, `cosmos_get_transaction`, `cosmos_get_governance`, `cosmos_get_block` |
| Solana | 5 | `solana_get_balance`, `solana_get_account`, `solana_get_block`, `solana_get_transaction`, `solana_get_signatures` |
| Sui | 2 | `sui_get_balance`, `sui_get_object` |

A balance tool is the one feature shared by all four groups, each ending in `_get_balance`. Block and transaction tools appear for EVM, Cosmos and Solana, while the Sui pair includes neither.

Beyond those shared names, each group has tools of its own. Only the EVM group has names that refer to receipts, logs, gas, token info and contracts, and it holds the only protocol tools that do not follow the `get` pattern: `evm_call`, `evm_estimate_gas` and `evm_call_contract`. Staking, validators and governance show up solely under the Cosmos prefix. Solana alone has `solana_get_account` and `solana_get_signatures`, and Sui alone has an object tool, `sui_get_object`.